# Code review: a Python summary of Compliance API settings

The script under review calls `GET /v1/compliance/organizations/{organization_id}/settings`, collects the boolean settings into its own dictionary `flags` (setting name to true or false), and summarizes three of them:

```python
def summarize(flags):
    return {
        "personal_envs_allowed": flags.get("claude_code_personal_environments_disabled"),
        "bypass_mode_blocked": not flags.get("claude_code_desktop_bypass_permissions_enabled"),
        "centrally_managed": flags.get("centralized_management_enabled", False),
    }
```

**`personal_envs_allowed` is backwards.** The API flag is true when the admin setting "Allow members to create personal environments" is off. True means that members cannot create personal Anthropic-hosted environments for Claude Code, nor start cloud sessions or scheduled tasks in them. Negate the value or rename the key.

**`bypass_mode_blocked` cannot be derived from this flag.** `claude_code_desktop_bypass_permissions_enabled` is a former admin setting, and false does not mean that Claude Code's bypass permissions mode is blocked. Blocking requires `permissions.disableBypassPermissionsMode` set to `disable` in Claude Code's managed settings. Remove the line.

**`centrally_managed` has an unsafe default.** `centralized_management_enabled` reports whether the parent organization is enrolled in Centralized Management, and only API keys that are not restricted to a single organization receive it. A missing entry should stay unknown.

```python
def summarize(flags):
    return {
        "personal_envs_blocked": flags.get("claude_code_personal_environments_disabled"),
        "centrally_managed": flags.get("centralized_management_enabled"),
        "org_search_allowed": flags.get("ask_your_org_enabled"),
    }
```

The added `ask_your_org_enabled` line reports whether members can search across the organization's connected sources. Keep matching on that name: the admin label is "Ask your org" or whatever name the organization has given the feature.